Priya leads a small data team and has written three Claude Code plugins, each a directory of skills and hooks that installs as one unit. She assumes that sharing them means uploading packages to some store, and she can't find an upload button anywhere.

What she needs is a plugin marketplace, and in Claude Code that is a catalog, not a hosted store. Any repository or directory becomes one when it contains this file:

```
.claude-plugin/marketplace.json
```

That file lists the plugins on offer and says where Claude Code should fetch each one. Priya can keep it in a repository or in a plain directory. Her teammates add the marketplace a single time and afterward install her plugins from it by name. Because she publishes it herself, Claude Code counts it as a third-party marketplace.